**Start empty, append, then parse with a guard**

Assembling a streamed Claude tool input by hand takes one string and three actions. The string starts empty when a tool call opens, grows as fragments come in, and is parsed only after the block has closed. Each action maps to a Messages API event:

1. Initialize `input_json = ""` at `content_block_start` with `type: "tool_use"`.
2. Run `input_json += event.delta.partial_json` at each `content_block_delta` with `type: "input_json_delta"`.
3. Parse at `content_block_stop`, handling failure, since valid JSON is not guaranteed.

Together these steps form the accumulation contract, which holds with and without `eager_input_streaming`.